**Troubleshooting: `409` responses when writing to a memory store**

Applies to Claude Managed Agents memory stores, the persistent collections of text documents ("memories") in public beta under `agent-memory-2026-07-22`. Method names are from the Python SDK's `client.beta.memory_stores.memories`. Two different errors share the `409` status, so check the error name before choosing a fix.

**`memory_path_conflict_error` from `create`**

Cause: a memory already sits at the `path` you supplied, and `create` never overwrites. Fix: the error includes `conflicting_memory_id`. If you meant to change that memory, pass this ID to `update`; otherwise choose an unused path.

**`memory_path_conflict_error` from `update`**

Cause: you passed a new `path` to rename a memory, for instance `path="/archive/2026_q1_formatting.md"`, and another memory occupies it. Fix: pick a free destination.

**`memory_precondition_failed_error` from `update`**

Cause: the request carried a `precondition`, the optional guard that stops a read-modify-write cycle from clobbering someone else's write, and its hash did not match the stored content. The guard has a single supported type, `content_sha256`. Fix: fetch the memory again and redo the change against what is there now.

```python
mem = client.beta.memory_stores.memories.retrieve(memory_id, memory_store_id=store.id)
# review mem.content and rebuild the edit before writing
client.beta.memory_stores.memories.update(
    mem.id,
    memory_store_id=store.id,
    content="CORRECTED: Always use 2-space indentation.",
    precondition={"type": "content_sha256", "content_sha256": mem.content_sha256},
)
```

The hash in the retry comes from the newly retrieved `mem`, not from the earlier read that caused the mismatch.